An empty log search puzzles the developer of a vineyard tour-booking assistant. He looked for Anthropic's access in the AWS region where his bucket lives and assumes nothing has connected.

He should change regions. For an Amazon S3 bucket used with Enterprise Frontier Safeguards (EFS), in beta on Claude Platform on AWS, the place to look is **Event history** in AWS CloudTrail in `us-east-2`, even when the bucket is in a different region. There he reviews the `AssumeRole` calls into the IAM roles that his setup created. Each one should come from the Anthropic AWS account that his setup file named, and any other caller goes to his Anthropic account team.

To log reads, writes and deletes of objects as well, he follows the separate guidance titled "Anthropic's calls in AWS CloudTrail".